**The Amazon Location Service Plugin: An Overview**

Amazon Location Service is the name of a plugin listed in the Claude plugin marketplace on claude.com. Its purpose is to guide developers through adding geospatial features to their applications with the service of the same name. Those features include maps, places search, geocoding (converting addresses to coordinates) and routing, and the guidance extends to authentication setup, SDK integration and best practices.

The plugin's listing divides its assistance into six capability areas:

1. Interactive maps with MapLibre GL JS
2. Places search and geocoding
3. Route calculation and optimization
4. Geofences and device tracking
5. Address verification
6. API key management

Five of these areas describe location features that an application can gain. The sixth, API key management, concerns the keys rather than a map or search feature.

Two kinds of support stand behind the six areas. One is written material: the plugin includes reference documentation on how to set up authentication, on patterns for integrating the SDK, and on avoiding common pitfalls. The other is a connection: the plugin connects to the AWS MCP server, which gives it live API access. A developer working with the plugin therefore has both documentation that ships with it and a live link to the API through that server.